The stored CA is the certificate authority that setup created for a Claude Enterprise MCP tunnel, and setup keeps it on later runs. To get a new one, delete the stored CA, working in the cluster or on the first host, and then run setup immediately. Don't delete it until the tunnel has room for a new CA under its limit of two. The deletion can't be undone, and nothing can renew the server certificate until setup passes.